A plant nursery's tool rewrites care guides with many helpers, and the developer can see each one start and finish but never the text it produces. That split is how Claude Managed Agents (beta) routes events for threads of a workflow run, the execution of a program the agent wrote to run many agents. Four events from each run thread also reach the primary stream (the session's event stream):

- `session.thread_created`
- `session.thread_status_running`
- `session.thread_status_idle`
- `session.thread_status_terminated`

Message events stay on the thread's own stream. To preview a guide being written, take the `session_thread_id` from a status event and stream or read that thread. If the nursery prefers not to hold a connection open, the server sends thread webhooks for run threads as it does for any child thread. The `workflow_run.*` events themselves don't trigger webhooks.